Building a dashboard for a marathon's results-checking agent, a developer pipes the worker's output into a log store and finds that each entry arrives as one unstructured string. She considers writing a small parser to split the lines into fields.

A flag handles this. The `ant` CLI worker, which serves a `self_hosted` environment in Claude Managed Agents (beta), has a `--log-format` option that controls its log output. The default is `text`, which is what she has been collecting. The value intended for structured log ingestion is `json`:

```bash
ant beta:worker poll --log-format json
```

The flag has to stay in the worker's start command on the production host. A worker launched without it writes its logs in `text` format.